**Seeing a publisher's script before it runs**

Jonas, a contractor, has been asked to install a client's formatting plugin. He heard that the install executes a script on his laptop to get a download token, and he wants to read what it is first.

Claude Code shows him. The script is the plugin entry's `headersHelper` command, whose output becomes the HTTP headers for the archive download. Each time he installs or updates a single plugin in one of these places, he sees the command and the archive URL, and the command runs only after he accepts:

* the plugin's own view in `/plugin` in a terminal session
* `claude plugin install` or `claude plugin update` in the shell
* the **Manage plugins** dialog of the VS Code extension, version 2.1.290 or later

```
claude plugin install my-plugin@your-marketplace
```

He shouldn't type `/plugin install` for this: on v2.1.339 or later, some typed forms run the command without a prompt.